Every evening a logistics company's Ruby job summarizes delivery notes, launching several hundred threads at once through a single client with a 20-second limit. Some calls raise `Anthropic::Errors::APITimeoutError`, although the same notes go through without trouble when sent one at a time.

Waiting for a connection can explain this. In the Anthropic Ruby SDK, each `Anthropic::Client` has its own HTTP connection pool, 99 connections by default. Once all of them are checked out, further requests queue until a connection becomes available, and the time spent in that queue counts toward the request timeout. A request can thus use up its 20 seconds partly in line.

The developer can run fewer calls at once than the pool holds, or allow more time with the `timeout` option, which is in seconds:

```ruby
anthropic = Anthropic::Client.new(timeout: 120)
```